**Project updates in the Linear GraphQL API**

A project update in Linear is a status-update post with five fields: `body`, `health`, `user`, `project` and `createdAt`. The queries `projectUpdates(filter)` and `projectUpdate(id)` read these posts, and `projectUpdateCreate` publishes a new one from a `projectId`, a `body` and a `health` value. The linear-api skill reference in Anthropic's claude-tag-plugins repository documents the three calls.

```graphql
projectUpdates(filter)
projectUpdate(id)
projectUpdateCreate(input: {projectId, body, health})
```